**When the Databricks plugin's hooks run**

Three moments trigger hooks in the Databricks plugin listed in the Claude plugin marketplace: the start of a session, the submission of a prompt, and the point just after a tool call. The hook tied to session start is `SessionStart`, the one tied to prompt submission is `UserPromptSubmit`, and the one that follows a tool call is `PostToolUse`.